**Q: Why aren't the polyfilled attributes in the Anthropic C# SDK public, and should I polyfill immutable collections the same way?**

A polyfill here is a local copy of a type that a target framework lacks. In anthropics/anthropic-sdk-csharp, polyfilled attribute and compiler types stay `internal` because public copies collide with the polyfills that consumers define in their own code. Immutable collections are handled differently. Types that ship as netstandard2.0 packages, such as `System.Collections.Immutable` and `System.Threading.Tasks.Extensions`, are referenced rather than polyfilled, so add the package reference instead of writing a copy.